OBF token mapping is a requirement for Zoom Meeting SDK apps that use OBF (On-Behalf-Of) tokens: the app must map users to their meetings. An OBF token is tied to a specific attending user and a specific meeting ID. The partner-built Zoom plugin's bot-authentication reference (anthropics/knowledge-work-plugins) names two ways to build the mapping. One is the Zoom Meetings API, using `GET /users/{userId}/meetings`. The other is a calendar integration that parses meeting invites from Google Calendar or Outlook.